Hoping for a gradual rollout, a developer of a chess-training site plans to have Anthropic enable the one-click registration prompt for his connector and then restrict it to three friends while he looks for bugs.

That order doesn't work. With sign-up from your connector, part of the Signing in with Claude beta, the dialog box that offers **Continue with Claude** can't be limited to testers after Anthropic turns it on. The place for a private trial is the connector's test page on claude.ai, which he should use first. The test page displays the dialog box at each click of **Connect** or **Test again**, so he can run through the flow repeatedly. Testing there doesn't start a review by Anthropic, and requesting one remains a separate step for when he is satisfied.